Farid tests MCP servers all day and keeps mistyping long flag names, so he maintains a cheat sheet beside his keyboard. The MCP Inspector CLI can give his shell completions instead. `--completion` accepts `bash`, `zsh` or `fish`, prints a completion script for the `mcp-inspector` command, and exits without connecting to any server. In bash, he can load the script straight from the command's output:

```bash
source <(mcp-inspector --cli --completion bash)
```

A zsh or fish user passes that shell's name to `--completion` to get the matching script. One maintenance step matters: after Farid upgrades the Inspector, he should regenerate the script so that it picks up any new flags.